A program manager at a wealth firm has approval to bring AI into the business but no order of steps, and he needs to tell his sponsors what comes first and what comes later. Anthropic's deployment guide for financial services contains an adoption playbook for Claude built in three phases: foundation, pilot, and scale. For each stage, the playbook gives the actions and pro-tips that Anthropic says work there. In its May 5, 2026 article "Deploying Claude across financial services," Anthropic called it a playbook "firms can run against today," and said the guide was put together to help leaders chart their rollout. The manager can lay out his plan against those three phases in that order.